The `write:plugins` scope is what an Admin API key needs in order to call Create Plugin Version, the Claude Plugins API endpoint at `POST /v1/organizations/plugins/{plugin_id}/versions` that uploads a new version of an organization-owned Plugin. An Admin API key carrying that scope is the accepted credential for the endpoint. The Plugins API serves Claude Enterprise organizations only, excluding Claude Console organizations and those with HIPAA readiness enabled.